# Decision Guide: Choosing Arguments for `/pr-review-toolkit:review-pr`

The `review-pr` command of the PR Review Toolkit plugin (anthropics/claude-plugins-official) reviews a pull request with specialized agents. Its arguments, called review aspects, limit what gets examined, and its tips advise targeting specific aspects when the concern is already known.

**What are you worried about?**

- For the accuracy and maintainability of code comments, pass `comments`.
- For test coverage quality and completeness, pass `tests`.
- For silent failures in error handling, pass `errors`.
- For type design and invariants, if new types were added, pass `types`.
- For a general review against project guidelines, pass `code`.
- For clarity and maintainability, pass `simplify`, which simplifies code after it has passed review.
- With no particular concern, pass `all` or nothing, since `all` is the default and runs every applicable review.

**Is there more than one concern?** Separate the aspects with spaces. The first line below reviews only test coverage and error handling, and the second reviews only code comments:

```
/pr-review-toolkit:review-pr tests errors
/pr-review-toolkit:review-pr comments
```

**One agent at a time, or all at once?** Sequential launching finishes each report before the next begins, is easier to understand and act on, and suits interactive review. Parallel launching happens when the user requests it. It starts all agents simultaneously, is faster for a comprehensive review and returns the results together:

```
/pr-review-toolkit:review-pr all parallel
```

**When should it run?** The tips say to run early, before creating the PR and not after. They also advise fixing high-priority issues ahead of lower-priority ones and re-running after fixes to verify that the issues are resolved.